**Questions and answers on effects in the slack-gif-creator skill**

These answers concern slack-gif-creator, a skill for animated Slack GIFs in Anthropic's anthropics/skills GitHub repository.

*Is there a ready-made template for a shake, a bounce or a zoom?*
No. Rigid animation templates and pre-made functions are among the things the skill says it does not provide, along with emoji font rendering (unreliable across platforms) and a built-in library of pre-packaged graphics. It offers knowledge of Slack's requirements and animation concepts, utilities (GIFBuilder, validators, easing functions), and the flexibility to write animation logic with primitives from PIL, the Python imaging library.

*How is a shake made to feel natural?*
The base movement is an oscillating offset computed with `math.sin()` or `math.cos()` of the frame index and applied to the x position, the y position, or both. Adding small random variations supplies the natural feel.

*Which easing suits a dropping ball?*
Easing makes motion smooth instead of linear, and it is applied with `interpolate()` from the skill's `core.easing` module. A bounce uses two kinds: `easing='ease_in'` while the object accelerates in its fall, and `easing='bounce_out'` when it lands. Gravity is applied by making the y velocity larger each frame.

*Are zoom in and zoom out mirror images?*
Their ranges differ. Zooming in scales from 0.1 up to 2.0 and crops the center. Zooming out begins at 2.0 and ends at 1.0.

*Can a zoom be made more dramatic?*
Motion blur is an optional addition for drama, and it is produced with a PIL filter.